**Which ID goes at the end of the URL when I delete a connector request block? Does the block have its own?**

Use the connector's directory ID. In `DELETE /v1/organizations/connector_request_blocks/{directory_connector_id}`, the path parameter `directory_connector_id` is a string that identifies the connector's listing in the connector directory, and it begins with the prefix `mcpd_`. You can copy it from objects you may already have: Connector Requests and Connector Request Blocks both carry the same value in `directory_connector.id`. So if you are looking at a block you want to remove, take its `directory_connector.id` and place that in the path. The endpoint is part of the Claude API's Connectors API, a beta for Claude Enterprise organizations.